The Ample Computer plugin page in the Claude marketplace carries a warning about trust: "Only use plugins from developers you trust." The page gives its reason. Anthropic does not control which tools developers make available, and it cannot verify that those tools will work as intended or that they won't change.